An agent in a domain-management dashboard asked to delete a batch of DNS records, and the request came through marked as refused. The developer began writing two things: a message telling the agent about the refusal, and an admin button to force the deletion through.

Neither fits Claude Managed Agents (beta). When a custom tool call has `evaluated_permission` set to `deny`, the application skips it and executes nothing. The agent receives a tool result saying the call was denied, so it learns the outcome.

The override button would fail. A `user.tool_confirmation` event is valid only for calls evaluated as `ask`; for any other call the API returns a 400 error, and a client cannot override calls the server denied under the `auto` policy. Because the application runs custom tools itself, the skip is essential: a handler that ignores the field can still delete the records.